# How to Respond to a Suspected MCP Tunnel Breach on Docker Compose

Use this procedure when you believe the tunnel token, the TLS keys or the proxy host of an MCP tunnel on Claude Platform (research preview) has been compromised and the deployment runs on Docker Compose. The tunnel stack is the set of components you run, including the proxy and cloudflared. Work through the six steps in order.

1. **Stop the tunnel stack.** Breach response adds a zero timeout:

   ```bash
   docker compose down --timeout 0
   ```

   An ordinary teardown uses plain `docker compose down`. A Helm deployment would run `helm uninstall mcp-tunnel -n mcp-tunnel` in either case.

2. **Detach the upstream MCP servers**, which are the servers behind the tunnel. Two places need attention. Take the servers out of any Managed Agent sessions that use them, and stop sending their URLs in the `mcp_servers` block of Messages API requests.

3. **Archive the tunnel.** This invalidates the tunnel token and detaches the domain. Do it from the **MCP tunnels** list in the Claude Console, or over the API.

4. **Report to Anthropic support** that you suspect a compromise.

5. **Rotate downstream credentials.** Provision a fresh tunnel, and rotate any OAuth tokens that the affected MCP servers issued.

6. **Review logs before restoring service.** Read the proxy, cloudflared and MCP server logs for the window of suspected compromise. The new tunnel comes online only after that inspection.